Developers who want Claude to resume from a cached prefix instead of reprocessing a repeated prompt have two setups to pick from in the Messages API. The lighter one adds a single field to the request body and lets the system choose where the cached prefix ends; this is automatic caching, switched on by a top-level `cache_control`. The other marks chosen content blocks one by one with `cache_control`, and those marks are called explicit cache breakpoints. Any active Claude model accepts either setup, although Amazon Bedrock (`bedrock-runtime`) lacks the automatic one.